A marketing leader reworking a team's methods may want to know what good looks like before changing anything. One answer in the Claude marketplace is to begin from a reference process for the leader's own function, supplied with key performance indicators (KPIs) and benchmarks that are sourced. The plugin whose listing makes this offer is Kowalah.